**"Notes / limitations" in the claude-code-playground entry template**

"Notes / limitations" is a section of the README template that authors copy for each entry in anthropics/claude-code-playground, the GitHub repository maintained by the Anthropic DevRel team. It covers four kinds of content: known rough edges, things that are hard-coded, what the author would do differently, and anything a reader should not rely on. In the template it comes after "Run it" and before "Dependencies".